The pyright-lsp plugin, which brings the Pyright language server for Python to Claude Code, lists two supported file extensions in its README. The first is `.py` and the second is `.pyi`. Files ending in either one fall within the scope of the plugin, whose stated job is static type checking and code intelligence. Anthropic keeps the plugin in its `anthropics/claude-plugins-official` GitHub repository.